**A deploy script that keeps making copies**

A ferry operator's timetable assistant runs on Claude Managed Agents. Its deploy script creates the agent afresh on every release, so duplicates have piled up.

The recommended way to define these resources is `ant apply`, a command of Anthropic's `ant` CLI. Each resource becomes a file in the repo. The command prints a plan, creates or updates only what differs, and writes each resource's ID into `claude-lock.json`.

```sh
ant apply agents/timetable.md environments/cloud.yaml
```

Run this way, it needs a terminal, because it asks for confirmation. The developer commits `claude-lock.json`, which the next run uses to update the same resources instead of creating new ones. The CLI has to be `ant` 2.18.0 or later, since earlier versions can refuse to apply some agents and deployments.